**Q: How is the launch-your-agent interview supposed to run? Long questionnaire?**

The founder interview in the launch-your-agent Claude Code skill, which configures an agent on Claude Managed Agents, has eight question clusters run iteratively, never as a form. It opens lightly with a couple of warm sentences and 2–3 archetype examples, then goes to Q1. There is no boundaries block and no process talk at the start.

A founder telling their story usually answers 2–4 clusters at once, so the skill tells Claude to ask only what is still open. When the possible answers can be enumerated, such as which task, sources or schedule time, Claude uses AskUserQuestion with concrete options. Open-ended questions are kept to one per turn.